**Contract skills in Claude for Legal and the Word sidebar**

Claude for Legal, Anthropic's `anthropics/claude-for-legal` repository of plugins for legal work, authors every contract-touching skill to run in the Claude for Word sidebar, and tracked changes are the output mode. The skills covered are `commercial-legal:review` (for vendor agreements, NDAs and SaaS subscriptions), `commercial-legal:amendment-history`, `ip-legal:ip-clause-review`, `ai-governance-legal:vendor-ai-review`, `privacy-legal:dpa-review`, and the diligence extraction in the `corporate-legal` plugin. Like every output from these plugins, the resulting markup is a draft for attorney review and not legal advice.